A price-comparison tool renders each Claude API response separately. One response opens with fetched page content for a call that appears nowhere in it, and the renderer treats it as an orphan.

The call is in the previous response. There, Claude called `web_fetch`, a server tool run by Anthropic, alongside the app's own client tool, so the fetch was deferred. Once the app sends its `tool_result` blocks, the API attaches them to the still-open assistant turn, runs the deferred server tool, and lets Claude continue.

For a server tool that Claude called directly, the next response begins with the result block, here `web_fetch_tool_result`. Its `tool_use_id` equals the `id` of the earlier `server_tool_use` block, such as `srvtoolu_01HxbWnMRmbWyMfUtJKC45rA`. Newly generated content and a fresh `stop_reason` follow. The renderer should remember unanswered call IDs across responses and pair by ID.